Anthropic's Life sciences AI adoption index page argues that AI errors in life sciences have real consequences. It gives three examples: a misplaced finding in a regulatory submission, a flawed protocol, and a citation that doesn't hold up under review. The page adds a second difficulty for organizations adopting AI in this field, which is that life sciences data is fragmented across discovery, development and manufacturing.